A team that wants new or outside contributors held to tighter review standards can gate a GitHub Actions job on the author's association with the repository:

```yaml
if: github.event.pull_request.author_association == 'FIRST_TIME_CONTRIBUTOR'
```

Combined with a `pull_request` trigger on `opened` and `synchronize` (new commits), this condition targets one specific contributor type. The pattern comes from the example titled "Review PRs from External Contributors" in `docs/solutions.md`, the solutions guide of anthropics/claude-code-action. One limit applies: in its published form, the example leaves pull requests from forks without a Claude run.